Contractor Wen Li works for two agencies, each with its own claude.ai organization. After she signs in to the second one, the first agency's plugin catalog still appears in Claude Code but looks empty. She worries that the tools she installed last month are gone.

They aren't. The catalog is a marketplace added from claude.ai, the kind Claude Code registers under a local name starting with `claudeai-`, such as `claudeai-organization-library`. Signing out, or signing in to a different claude.ai organization, leaves that marketplace configured, but it shows no plugins. Anything Wen Li already installed from it keeps loading.

Marketplaces from claude.ai are available in terminal sessions where plugins sync from the claude.ai account, and adding one requires Claude Code v2.1.273 or later.